`effort` lives inside the `model` object, which matters when overriding the model for one Claude Managed Agents (beta) session. A `model` value in `agent_with_overrides` replaces the agent's whole `model` object, and the agent's `effort` goes with it. An override such as `{"id": "claude-sonnet-5-6"}` has no `effort`, so the session runs at the default effort level of `claude-sonnet-5-6`. Setting `effort` within the override's `model` object selects a specific level. Choosing a level that the model doesn't support returns a 400 error.